`allowedOrganizationUuids`, set under `claudeAiImport`, defines the organization allowlist in Claude Desktop on 3P, the desktop app configured with a third-party inference provider. It limits import to the claude.ai organizations an admin lists, by sign-in only, and refuses personal accounts. Setting it turns off import from a file and import from earlier local sessions. The automatic import of earlier third-party sessions isn't affected. The setting requires Claude Desktop 2.26454.0 or later.